**Enabling a plugin mid-session: when do its MCP servers connect?**

*I enabled a Claude Code plugin and ran `/reload-plugins` in a session that has no interactive terminal. The plugin's MCP tools never appeared. Bug?*

That is how such sessions behave. In general, if you enable or disable a plugin during a session, Claude Code connects or disconnects the plugin's MCP (Model Context Protocol) servers when the change applies.

A session without an interactive terminal is the exception. There, `/reload-plugins` doesn't connect or disconnect plugin MCP servers, and those changes take effect in your next session. The limit covers both directions, so `/reload-plugins` also won't disconnect the servers of a plugin you just disabled. Start a new session to pick up the change.